To find the Claude Console tool for trying a model or an API feature without first writing code, look under Build. The item listed there is Playground, which Anthropic renamed from Workbench. Anthropic's announcement of the rename pictures the Console with Playground chosen under Build and the page's templates in view.